**The `current-audio-change` event (Zoom Video SDK for Web)**

`current-audio-change` tells a Zoom Video SDK for Web app that the current user's audio state changed. Its payload holds `action`, `type` and `source`. The Zoom plugin's guide handles four actions: `'join'`, `'leave'`, `'muted'` and `'unmuted'`. On a join, `type` is `'computer'` or `'phone'`. On a mute, `source` has a value such as `'active'` or `'passive(mute all)'`.

```javascript
client.on('current-audio-change', (payload) => {
  const { action, type, source } = payload;

  switch (action) {
    case 'join':
      console.log('Joined audio via:', type);
      break;
    case 'leave':
      console.log('Left audio');
      break;
    case 'muted':
      console.log('Audio muted', source);
      updateMuteUI(true);
      break;
    case 'unmuted':
      updateMuteUI(false);
      break;
  }
});
```